**Q: I'm profiling a private company owned by a private equity firm. What will the header of the S&P Global IB/M&A tear sheet look like?**

The tear-sheet skill in S&P Global's plugin (anthropics/financial-services) builds the header as a key-value block. Its fields are company name, ticker and exchange, HQ location, year founded, approximate headcount, market cap or valuation, enterprise value, and ownership. Ownership is one of Public, PE-backed (with the sponsor named), Family or Other. For a private company, the skill tells Claude to note "Private Company" prominently and skip the ticker and exchange. The market cap field shows the latest known valuation instead. In your case ownership would read PE-backed, with the private equity sponsor named.